Getting a real file that can be opened, shared with others, or edited further, without pointing out each relevant document by hand, is what Claude Cowork offers after a working location has been set. Cowork locates the pertinent material itself and saves its output in that same place. The location is either a Project or, in the desktop app, a folder on the computer, picked with Work in a folder.